**Q: I shoot long interviews and keep seeing "Eddie AI" mentioned alongside Claude. What is it, exactly?**

Eddie AI is a plugin listed in the Claude marketplace, and it is aimed at video editing. According to its listing, it turns hours of interview footage into a cut that you can finish in Premiere Pro, DaVinci Resolve or Final Cut Pro (FCP). The listing's tagline puts the goal this way: "Turn hours of footage into a story you can share." The work is divided between Claude and Eddie. Claude reads the transcripts and checks the shots, Eddie builds the edit, and the finishing can happen in one of those three editing programs.